`--agent` and `--environment-id` are the two inputs that `ant beta:sessions create` uses to start a Claude Managed Agents session. Adding `--transform id --raw-output` makes the command output the new session's ID. On a self-hosted Docker Compose stack, you capture that ID in `SESSION_ID` and then open a chat with the agent:

```bash
SESSION_ID=$(ant beta:sessions create --agent "$AGENT_ID" \
  --environment-id "$ENVIRONMENT_ID" --transform id --raw-output)
ant beta:sessions connect "$SESSION_ID"
```